Ingrid edits an online magazine about architecture. She wants her articles to appear in search results, has a different view about their use in AI training, and has not yet decided about cases where a person asks an AI tool to fetch a page. She would like to consider each question on its own.

SEO Toolkit & AI Visibility - Automations.app, a plugin in the Claude marketplace on claude.com, has a skill named `ai-crawler-policy-matrix` for this. Its listing says the skill reviews "independent search, training and user-triggered access preferences," so the three kinds of access are treated as separate preferences.

The listed inputs are the owner's published-content policy, robots.txt, provider crawler docs and verified public access. Ingrid would bring the magazine's policy on its published content, the site's robots.txt file, the providers' documentation for their crawlers, and verification of what is publicly accessible.